**Is a workspace on Anthropic-managed storage covered by EFS?**

*We got access to Enterprise Frontier Safeguards, so I've been telling my team that all our workspaces are on it. One still uses Anthropic-managed storage. That counts too, right?*

It doesn't. Enterprise Frontier Safeguards (EFS), in beta, is Zero Data Retention for eligible organizations using Claude's most capable models. It works by sending Sealed Safety Data, the encrypted copies of your prompts and responses, to a bucket in your own cloud account. For a workspace on Anthropic-managed storage, Anthropic is the one storing that workspace's Sealed Safety Data, and for that reason the workspace isn't on EFS.